Engineering manager Kofi sees that a coding session reached his team's cloud account overnight, and he wants to find the chat conversation that started it.

When a Claude Code session originated from Slack, the Compliance API's `ccr_agent_proxy_anthropic_oidc_token_exchanged` activity, returned by `GET /v1/compliance/activities`, points there. The event records the Claude Code agent proxy obtaining short-lived cloud credentials, and its optional `slack_threads` array lists the threads in the session's provenance, at most 64 entries. Each entry holds:

- `channel_id`, e.g. "C0123ABCDE"
- `team_id`, the workspace, e.g. "T0123ABCDE"
- `enterprise_id`, e.g. "E0123ABCDE", empty for workspaces outside an Enterprise Grid
- `thread_ts`, e.g. "1714000000.123456"

Kofi may find `thread_ts` empty, which means no thread is recorded. That happens, for example, with a session bound to a whole channel or one that began before its thread existed. He still has the channel ID to start from.